Activity logging for Claude in Microsoft Foundry is something Anthropic recommends doing on at least a 30-day rolling basis, so that you can understand usage patterns and investigate potential issues. You configure Azure's logging services in your own Azure subscription. Enabling them does not give Microsoft or Anthropic access to your content beyond what is necessary for billing and service operation.